**How to pull one month of connector usage**

This procedure uses the Claude API endpoint `GET /v1/organizations/analytics/connectors` (Get Connector Usage). It requires a Claude Enterprise plan and an API key with the `read:analytics` scope.

1. **Set the first day with `starting_date`.** The value is a UTC date in YYYY-MM-DD format, it is inclusive, and it cannot be earlier than 2026-01-01. Sending it turns on rollup mode, in which each entity gets one row aggregated over the whole range. Leave out the single-day `date` parameter, because the two are not used together.

2. **Set the end with `ending_date`.** This UTC date is exclusive, so a report on all of March ends on April 1. It is valid only together with `starting_date`, and it can be at most today and at most 366 days after the start.

   ```
   GET /v1/organizations/analytics/connectors?starting_date=2026-03-01&ending_date=2026-04-01&limit=500
   ```

3. **Follow the pages.** `limit` accepts 1 to 1000 results per page and defaults to 100. Send each response's `next_page` value back as `page` in the following request. If `ending_date` was omitted, it defaults to today, and that date is resolved once when the first page is served and reused for the remaining pages.

4. **Read the numbers by field type.** Addable counters are summed across the days. Distinct counts are never summed where that could count something twice. A field's range value is instead recomputed exactly over the window, approximate with a typical error under 2%, or null. Creation-event counts, whose per-day values cannot overlap, are reported as a per-day sum that is itself exact. Each field's description states which treatment applies.